Continuing a conversation over several turns with Claude Fable 5 or Claude Mythos 5, both launched June 9, 2026, meant sending part of each earlier response back untouched. This requirement held whenever the conversation stayed on the same model. It applied even though the application never saw the model's full reasoning, since the raw chain of thought was not returned by either model. The pieces that had to be passed back unchanged were the thinking blocks.